**Why removing the local storage folder does not clean a Claude for M365 export**

Someone who deletes the local storage folder from an exported copy of a user's add-in data has still left credentials behind. Connector tokens sit in a different store, `claude-mcp-gateways`, which a Claude for M365 export also holds. The local storage copy is what brings the sign-in credentials into the export together with the conversation text, and the whole folder should be handled as a secret. Having those credentials in the export does not spare a rebuilt machine from signing in again.